# Decision guide: moving a Windows device from the standard to the offline Claude Desktop package

The right way to replace the standard package of Claude Desktop on third-party (3P) with the offline `.msix` depends on what the device holds. Open an elevated Windows PowerShell session and list both the installed and the provisioned packages:

```powershell
Get-AppxPackage -AllUsers -Name Claude
Get-AppxProvisionedPackage -Online | Where-Object DisplayName -eq 'Claude'
```

**One installed package, provisioned, with a `Version` older than your offline package.** Nothing needs removing. Each signed-in user selects **☰ > File > Exit** in Claude Desktop, you back up each user's data, and then you run:

```powershell
Add-AppxProvisionedPackage -Online -PackagePath <path to offline .msix> -SkipLicense
```

The new version reaches users after their next Windows sign-in.

**One installed package with the same `Version`.** Use the dedicated procedure for replacing a package when the versions match. Two shortcuts fail. Running `Add-AppxProvisionedPackage` alone ends in error `0x80073CFB` ("The provided package is already installed") and strips the standard package's provisioning. Anthropic's `Install-Claude.ps1`, when the package is provisioned, prints "Nothing to do.", exits with code 0 and leaves the standard package where it was.

**More than one installed package.** Have every user sign out of Windows, sign in again, start Claude Desktop, and select **☰ > File > Exit**. Rerun the two listing commands and choose again.

**Still more than one, or any other result.** Remove nothing, and contact your Anthropic representative.